Working out which law covers a person's request about their personal data depends on both parties. The location of the individual (the data subject) matters, and so do the organization's own presence and activities, which determine the laws that apply to it. The handler also has to establish the specific requirements and timelines involved. These three checks are how the compliance-check skill of Anthropic's Legal Productivity Plugin identifies the applicable regulations. The skill warns that regulatory requirements change frequently and should be verified with authoritative sources.